email-to-estimate-invoice is a skill that comes with "[Retiring] Intuit QuickBooks", a plugin in the Claude marketplace. It turns a customer email thread into a ready-to-send QuickBooks estimate or invoice. Its description names requests such as "create an invoice from my email thread" as the time to use it. The connector behind the plugin is retiring and stops working in January 2027.